**Glossary: terms in the `cma-sandboxes` Helm chart for Claude Managed Agents**

**Sandbox-per-session pattern.** A way to self-host Claude Managed Agents in which no two sessions share a sandbox. Every session starts in a fresh one, and that sandbox can be given a separate filesystem, separate resource limits and separate network controls. Managed Agents is a beta feature on both the Claude API and Claude Platform on AWS, under the beta header `managed-agents-2026-04-01`.

**`cma-sandboxes`.** The Helm chart that Anthropic publishes, together with its images, to run this pattern on a Kubernetes cluster that you operate. GKE, Amazon EKS and other clusters can host it.

**Dispatcher.** The chart component that polls the environment's work queue and assigns a dedicated pod to each session. It is the sole holder of the environment key; sandbox pods never hold it.

**Sandbox pod.** The pod where a session's work runs. It executes under gVisor, sits behind the network policies that the chart installs, and has a filesystem and resource limits of its own.

**Session affinity.** The rule that all messages of one session are routed to that session's sandbox.

**Idle timeout.** The `sandbox.idleTimeout` setting, 30 minutes by default. A session that has been idle that long has its pod stopped.

**`/workspace` volume.** Session storage that survives a stopped pod. It remains until the session ends, and when another message arrives, a pod starts on that same volume.

**Warm pool.** Pods held ready for sessions that haven't started yet. `sandbox.warmPoolSize` controls the number and defaults to two. Google Kubernetes Engine is the exception: the chart keeps no warm pool there.